The runner egress rule, which restricts outbound traffic from self-hosted Claude Code runners, decides whether a session can call the Anthropic API without the self-hosted Agent Proxy (public beta). Wherever the rule allows that access, sessions can use it. One example is a runner that registers directly with Anthropic, since such a runner needs direct access to the API. For as long as the direct route stays open, don't rely on the Agent Proxy to limit where sessions send data.